Gustav's team pinned Claude Code at v2.1.210 and hasn't updated. He opens one of his unattended jobs in a terminal, types `/mcp`, and reads `Can't open MCP settings in a background session`. A coworker on a newer release insists that attaching should be enough.

Both observations are right for their versions. Background sessions run without an interactive terminal of their own. From v2.1.208 through v2.1.212, Claude Code refused `/install-github-app`, the `/mcp` settings list, and the authentication actions in the MCP server menu in a background session even while a terminal was attached. On those releases, attaching again changes nothing.

Gustav can start a regular `claude` session and run the command there, or he can upgrade. From v2.1.213, these commands work while a terminal is attached. Before v2.1.208, they opened their dialog inside the background session.